A test for a parking-garage help bot's tooling expects a failed lookup to print exactly `Agent not found.`, and it keeps failing on an extra line. The developer had already trimmed the error down to its message and assumed that nothing else would remain.

The `ant` CLI prints the request line (method, URL and response status) before the error body, even with `--transform-error error.message --raw-output`. Those flags reshape only what comes after that line. With an ID that no agent has:

```bash
ant beta:agents retrieve --agent-id agent_011CZZVDfwpymJkThABEftc3 \
  --transform-error error.message --raw-output
```

```text
GET "https://api.anthropic.com/v1/agents/agent_011CZZVDfwpymJkThABEftc3": 404 Not Found
Agent not found.
```

The test should expect both lines from this Claude API error, in that order, or compare only the second one. Error output goes to stderr, and the command exits with code 1.